**Meeting minutes: hotel group, guest booking assistant kickoff**

*Subject.* Building a shopping agent (the customer-facing assistant) from Claude for commerce, an open-source blueprint on Claude. The group noted that it is reference code to fork and adapt, not a hosted service. The team will adapt it by hand.

**1. Platform.** The infrastructure lead wants model traffic to pass through the company's own gateway. The blueprint allows this on two runtimes, the Messages API runtime and the Claude Agent SDK runtime. The same two can alternatively run on Amazon Bedrock, Microsoft Foundry, or Claude Models on Google Cloud (Google managed), or against the Claude API. Decision: Messages API runtime, through the gateway.

**2. Model identifiers.** A developer asked how to write the model ID and where the platform gets configured. Both answers are in the repository's deployment guide, which lists the ID format each path expects and shows where each path makes its platform selection. Action: follow that guide for the Messages API path.

**3. Integration.** Hand adaptation revolves around implementing a backend interface, either shopping or merchant, over the company's own services. Only the shopping interface is in scope this quarter. The repository's backend guide will be the reading for the integration pair. It walks through checkout hand-off, identity and credentials, products with options, and ordered flows.

**4. Branding.** The developer adapting the reference sets three things: brand name, assistant name, and voice. The guest experience manager will supply all three.

*Actions.*
- Infrastructure: confirm platform selection and model ID format.
- Integration pair: draft the shopping backend implementation.
- Guest experience: deliver the names and a description of the voice.